Rust is the SDK language in which a Claude agent with custom tools uses the manual agentic loop: your code calls the API, executes the tools Claude requests, sends back the results and repeats until the tool calls stop. The tool runner, the beta helper that automates those steps, is offered in the C#, Go, Java, PHP, Python, Ruby and TypeScript SDKs and is not available for Rust.